An administrator asked to look after a Claude Platform organization's federation issuers, the federation rules, and its service accounts does not need three separate tools. All three are covered by a single API within organization management. That API is the WIF Admin API, and its management operations are described at `https://platform.claude.com/docs/en/manage-claude/wif-admin-api.md`.